Priya is building a Windows desktop app for an online language school. She wants a settings menu where tutors pick a picture quality, and she needs to know which sizes exist before drawing the dropdown.

Her app uses the Zoom Video SDK for Windows. The Windows API reference in the partner-built Zoom plugin for Claude, kept in the GitHub repository anthropics/knowledge-work-plugins, lists the choices in the C++ enum `ZoomVideoSDKResolution`:

```cpp
enum ZoomVideoSDKResolution {
    ZoomVideoSDKResolution_90P,
    ZoomVideoSDKResolution_180P,
    ZoomVideoSDKResolution_360P,
    ZoomVideoSDKResolution_720P,
    ZoomVideoSDKResolution_1080P
};
```

There are five values, running from 90P through 180P, 360P and 720P to 1080P. Her mockup had a 480P entry, but the enum as listed has no such value, so she removes it. The finished dropdown has five rows, each mapped to one of these constants.